Who should receive the link when an end customer needs to connect their user profile in Anthropic's Verification Portal? Choose an admin or owner of that customer's Anthropic organization, because linking is limited to those two roles. Keep it away from everyone outside that customer too: until expiry, any person holding it is able to use it. Both cautions apply to the enrollment link your platform creates through the Claude API.